**Claude works in Excel and Word through our LLM gateway, but messages fail in Outlook. What's the overall fix?**

Claude for Outlook supports fewer models than the other Office add-ins. It needs Claude Opus 4.7 or later, or Claude Sonnet 5 or later. On a gateway that uses the default `gateway_api_format: anthropic`, your IT team does four things:

1. Serve a supported model under an ID that Outlook accepts. Claude Opus 4.7 as `claude-opus-4-7` works, and so does another supported model under its Anthropic model ID, such as `claude-opus-5`.
2. List that ID in the gateway's response to `GET /v1/models`.
3. Allow users' tokens to call the model.
4. Have each user reopen the Claude pane in Outlook.